**"Cowork requires hardware virtualization (KVM)" in Claude Desktop on Linux (beta)**

"Cowork requires hardware virtualization (KVM)" appears in the Claude desktop app on Linux (beta) when hardware virtualization isn't turned on for the machine. Cowork is the part of the app for longer agentic work, and on Linux its tasks run in a virtual machine that the app hosts with QEMU and KVM. The fix is in the machine's firmware settings: turn on hardware virtualization there, then restart the app so that it checks the requirement again.